Viewing your own Anthropic API keys, or creating a new one, is done on the API keys page in the Claude Console. Managing keys from a program is a different need. For example, a script may have to fetch the name and status of one key in the organization from its ID. That programmatic case is served by the Admin API's Retrieve API Key endpoint, `GET /v1/organizations/api_keys/{api_key_id}`, which needs an Admin API key and withholds the secret value.